`thinking` and `redacted_thinking` are the two block types for thinking in a Claude API response. Code that handles tool use has to preserve both. When it returns a tool result, it sends the assistant message whole, with every block of either type in its original order. A `thinking` block sent back in a request looks like this:

```json
{
  "type": "thinking",
  "thinking": "",
  "signature": "EqMBCkYICxIM..."
}
```